One code path is enough for an application that sends both pre-built and uploaded Skills to Claude. The code execution tool is needed either way, the `container` layout does not change, and neither does the environment in which the Skill runs. Where a Skill comes from and how it is managed are all that separate Anthropic Skills from custom Skills, the two sources of Agent Skills (folders of instructions, scripts, and resources) on the Claude Messages API.